**Is it true that a five-person company replaced its main software by rebuilding it with Claude?**

Yes, according to Lina Ochman, Anthropic's Head of U.S. SMB, in her September 10, 2026 article on the Claude SMB Tour. A five-person trucking compliance shop in Tennessee lost 60% of its clients in a market downturn and then received 30 days' notice from its core software vendor. The team rebuilt the system themselves with Claude. Their fuel tax filing error rate fell from 7% to zero, and Ochman reported that they were set up to handle twice their old peak volume with the same five people. She used the case to show AI acting as an equalizer when resources are tight.